**Q: One VM running the Claude Platform MCP tunnel via Compose looks like a single point of failure to me. Am I stuck with that?**

You aren't. The Docker Compose deployment for MCP tunnels (in research preview on Claude Platform) puts the tunnel stack on a single host as hardened containers, but you can replicate that same configuration on several hosts for availability. Get one host working, then repeat the configuration on the others.

Keep in mind what the Compose setup is meant to be: one reference approach to installing the stack. Anthropic leaves it to you, as the operator, to adapt it so that it satisfies your organization's security requirements. The built-in hardening doesn't remove that responsibility, whether you run one host or many.